**I'm fairly new to Managed Agents and my session spawns child threads. Do I have to subscribe to every child to know whether it's working, waiting or finished?**

Not for status. In Claude Managed Agents (beta), each thread status event is emitted on the thread's own stream and, for child threads, is also cross-posted to the primary stream. There are four of them:

- `BetaManagedAgentsSessionThreadStatusRunningEvent`: the thread has begun executing.
- `BetaManagedAgentsSessionThreadStatusIdleEvent`: the thread has yielded and is awaiting input.
- `BetaManagedAgentsSessionThreadStatusTerminatedEvent`: the thread has terminated and will accept no further input.
- `BetaManagedAgentsSessionThreadStatusRescheduledEvent`: the thread hit a transient error and is retrying automatically.

Keep idle and terminated apart, because an idle thread awaits input and a terminated one takes none. A rescheduled event means that the retry is automatic.